Claude Cowork was the tool that Joe Tustin, Cyera's Principal Technologist for Applied AI, said "meets us exactly where we are." Before seeing it, he had looked at open-source projects and found no shortage of code harnesses, but he said a UI "that's not very clearly built by engineers is pretty hard to find." Such tools make sense to someone who understands a routine or a cron job, he noted, but newcomers to those ideas would not know how to use them.